**Seeing the same error twice for one run**

When a Claude Managed Agents (beta) workflow run, the execution of a program the agent wrote, finishes with an `error` result, the stream reports that error once before `workflow_run.status_ended` arrives with it. The earlier report doesn't close the run, so keep following it until the end event. The exception is a report whose `workflow_run_id` is `null`: no run was created, as with a start the server refused. This report, holding a `type` and a loggable `message`, is `workflow_run.error`.